To detect exploitable vulnerabilities in code, deterministic scanning can be paired with Claude's reasoning. Checkmarx takes this approach, and its Claude Marketplace listing claims the pairing discovers the most comprehensive set of vulnerabilities that are exploitable. The component responsible for this detection step is Checkmarx Fusion SAST, where SAST stands for static application security testing.